Stable is the status of the text editor tool, the Anthropic-defined tool with which Claude views, creates and edits text files. That status holds on every platform that offers it: the Claude API, Amazon Bedrock, Amazon Bedrock (bedrock-runtime), Claude Platform on AWS, Claude Models on Google Cloud in both the Anthropic managed and Google managed forms, and Microsoft Foundry.